Data from an agent run on Claude Managed Agents does not vanish when the work stops: sessions hold state, and their transcripts are kept until the developer deletes them. In data handling terms, the label for this beta product is "Not eligible" for ZDR (zero data retention). Outcomes, the sub-feature in which an agent iterates on a deliverable until a grader's rubric is met, carry that label. It does not apply to self-hosted Managed Agents under Legacy ZDR, which is the stated exception.